A chess-coaching site explains one move at a time as players click through a game, and its developer wants the server's permissions as small as possible. For synchronous inference on one workspace of Claude Platform on AWS, the minimal IAM policy allows five actions on that workspace's ARN:

```json
{
  "Version": "2012-10-17",
  "Statement": [
    {
      "Effect": "Allow",
      "Action": [
        "aws-external-anthropic:CreateInference",
        "aws-external-anthropic:CountTokens",
        "aws-external-anthropic:GetModel",
        "aws-external-anthropic:ListModels",
        "aws-external-anthropic:GetWorkspace"
      ],
      "Resource": "arn:aws:aws-external-anthropic:us-west-2:123456789012:workspace/wrkspc_01AbCdEf23GhIj"
    }
  ]
}
```

This policy assumes the server authenticates with AWS SigV4. Two needs each call for a separate `Allow` statement with `Resource: "*"`. If the server has to enumerate workspaces, add one for `ListWorkspaces`, which is account-scoped. If it authenticates with an API key, add one for `aws-external-anthropic:CallWithBearerToken`, which does not bind to a workspace ARN.